**Archive Workspace on Claude Platform on AWS**

Archive Workspace on Claude Platform on AWS is reached at the regional host `aws-external-anthropic.$AWS_REGION.api.aws`. The request is signed with AWS SigV4 through curl's `--aws-sigv4` and `--user` options. It also sends the session token in `x-amz-security-token` and a workspace ID in `anthropic-workspace-id`. The Workspace being archived is the `$WORKSPACE_ID` in the path.

```bash
curl https://aws-external-anthropic.$AWS_REGION.api.aws/v1/organizations/workspaces/$WORKSPACE_ID/archive \
    -X POST \
    -H 'anthropic-version: 2026-10-21' \
    --aws-sigv4 "aws:amz:$AWS_REGION:aws-external-anthropic" \
    --user "$AWS_ACCESS_KEY_ID:$AWS_SECRET_ACCESS_KEY" \
    -H "x-amz-security-token: $AWS_SESSION_TOKEN" \
    -H "anthropic-workspace-id: $ANTHROPIC_AWS_WORKSPACE_ID"
```